A web developer building a store for a furniture maker has a still render of a chair and the company logo. The client wants both to move: a short loop on the chair's page and an animated logo. Later the client also asks for a cartoon mascot acting out a little story.

The Krea plugin for Claude has a skill named `krea-motion` for product, brand, and marketing motion. It covers animating a product still, render, logo, or mark, as well as reveal films and loops for the web and for a PDP (product detail page). The chair loop and the logo both belong there.

The mascot does not. The description of `krea-motion` says it is "Not for anime, character, or narrative animation" and points to `krea-generate`, another skill in the same plugin, instead.